Some authorization servers do not support an HTTPS URL as a client ID, so an MCP (Model Context Protocol) client has two optional fallbacks: pre-registration with static credentials, or Dynamic Client Registration (deprecated as of protocol version `2026-07-28`). Using either fallback is a MAY. Finding out whether one is needed is a SHOULD-level step: the client looks in the OAuth Authorization Server metadata for the property that advertises Client ID Metadata Document support, named `client_id_metadata_document_supported`.